**Code Review cost per review**

Code Review for Claude Code, which analyzes GitHub pull requests (PRs) for Team and Enterprise organizations, is billed based on token usage. A review costs $15–25 on average. That range is an average and not a fixed fee: the cost scales with the size of the PR, the complexity of the codebase, and how many issues require verification.